Ingrid wrote a generic Rust trait with five operations (make, read, edit, enumerate, remove) to cover the child resources in her organization's Claude configuration. It fit two resource kinds neatly, and on the third she has nothing to call for the edit operation.

The third kind is the target of a Claude Tag bundle. In the Anthropic Rust SDK, the beta accessor `client.beta().organization().claude_tag().bundles().targets()` offers `create`, `retrieve`, `list` and `delete`, and it has no `update` method. Its siblings `credentials()` and `domains()` differ: each has all five methods, `create`, `retrieve`, `update`, `list` and `delete`.

Ingrid can move the edit operation into a separate trait that only her credential and domain types implement. For targets, the accessor's write calls are `create(TargetCreateParams)` and `delete(TargetDeleteParams)`.